The prefix is the start of an API request, and it is what Claude Code's prompt cache matches against content the API recently processed. On a normal turn, the prefix equals the entire previous request, and only the latest exchange is new. Matching is exact: if anything in the prefix changes, everything after that point is recomputed. The cache does not work per file or per segment.